**I assumed I could sum `gen_ai.usage.*` over every OpenTelemetry span in a trace to get Claude token totals. After I added a Console telemetry destination, my numbers jumped. Why?**

You're counting each Messages API request several times. The SDK's CLIENT span, the Claude API's SERVER span, and the `anthropic.model_request` spans under the SERVER span (one per model run) all report the same usage.

Pick one source per request: either the SERVER spans or their `anthropic.model_request` children. Never add both, and never stack either on the CLIENT span. If context compaction ran, add the `anthropic.compaction` spans, which have their own usage. These spans are in beta and duplicates can arrive, so reconcile totals against the Usage and Cost API and don't bill from spans.